A small manufacturer has connected Claude to the old inventory server in its warehouse. The server copes with one query at a time but becomes unstable when several arrive together. The developer has noticed that Claude tends to send stock checks for multiple parts in one burst, and he has started sketching a queue to hold them back.

The bursts come from parallel tool calling: Claude's latest models run tool calls simultaneously when those calls don't depend on each other. A prompt can steer this behavior down as well as up. To reduce parallel execution, he can add this instruction:

```text
Execute operations sequentially with brief pauses between each step to ensure stability.
```

The line asks Claude to work step by step, leave short gaps between operations, and treat stability as the goal, which is what the warehouse server needs.